**I assumed every name dropped in `anthropic` Python 1.x had a successor, so I'm scripting a find-and-replace. What do `HUMAN_PROMPT` and `AI_PROMPT` map to?**

They map to nothing. The `anthropic` Python SDK 1.x removed `anthropic.HUMAN_PROMPT` and `anthropic.AI_PROMPT` with no replacement name. Your script can handle true renames, such as `BetaBase64PDFBlockParam` to `BetaRequestDocumentBlockParam`, but code that uses these two constants breaks on 1.x and has to be changed by hand.

Check the model while you are in those files. Code that is still on Text Completions usually pins a retired model (`claude-2.x` or `claude-instant-*`), and a retired model returns a 404 whatever the SDK version. Keep a model that is still served; otherwise switch to `claude-opus-5-6` and validate your prompts against it.